Every visitor question to a museum's audio-guide app sends the same long exhibit catalogue to the Claude API. The developer turns on prompt caching, puts the static catalogue first, and wants to know quickly whether replies arrive sooner.

A full evaluation is not needed for the timing. Prompt caching, a shorter prompt and a per-call setting can each be timed on one request shape with a timing probe, which measures the wait on that one kind of request. The developer times a typical visitor question with and without caching in the same run.

The timing says nothing about whether the answers about the paintings are still good. Until the change passes the project's eval, its set of tasks scored for quality, the number is labeled "quality not checked" and is not a win. Caching gets no exemption from that check.